Project numbers are part of the request to become an Enterprise Frontier Safeguards (EFS) platform on Google Cloud, one for every project that will call Claude with this beta feature. Get each with:

```bash
gcloud projects describe PROJECT_ID --format='value(projectNumber)'
```

The request also states the organization's name and whether it will bring its own encryption key. It goes to your Anthropic account team, which grants the approval and tells you when to accept the EFS terms for customer use.